**Q: The `policy.yaml` in the OpenShell quickstart for Claude Managed Agents has `SESSION_ID` and `ENVIRONMENT_ID` in it. OpenShell checks which token a request carries anyway, so swapping those for wildcards should be harmless, shouldn't it?**

It is not harmless, because the assumption is wrong. NVIDIA OpenShell matches a request's method and path, not its credentials. A wildcard in those positions would open the same routes on any other session that the sandbox held a credential for.

Leave both placeholders as they are. You don't have to edit them by hand: `on-work.sh`, the script that runs for each session the host claims, fills in `SESSION_ID` and `ENVIRONMENT_ID` per session.